An existing Anthropic Python SDK client does not need rebuilding when just one request calls for an extra hook. Assume `client` already exists and `timing_middleware` is a middleware function that the developer wrote to time requests. Inserting one method call ahead of `messages.create` applies the timing to that request, and later requests through `client` still run only the middleware it was created with. The method is `with_middleware()`. Don't close the client copy that it returns.

```python
message = client.with_middleware(timing_middleware).messages.create(
    model="claude-opus-5-6",
    max_tokens=1024,
    messages=[{"role": "user", "content": "Hello, Claude"}],
)
```